To name the bonds for a fixed income portfolio review and, if wanted, a rate shift to test, a user lists the bond identifiers with commas between them and then adds the scenario after the list. The scenario can be left off. That order, identifiers first and an optional shift such as +100bp (basis points) second, is the argument pattern of `/review-fi-portfolio` in the partner-built LSEG Financial Analytics Plugin, written in the command file as:

```
<ISIN1,ISIN2,...> [scenario e.g. +100bp]
```